**The database agent needs a new SQL rule at turn forty**

Forty cached turns into a database task, the operator decides that Claude Opus 5.6 should write every SQL statement as a parameterized query. Putting that rule where the original instructions live, in the top-level `system` field, would change the front of the prompt, and the Messages API would process all forty turns again. A switch of persona at that point raises the same problem. The cheaper route is to state the rule at the end of the history with operator weight, using a mid-conversation system message: an entry in `messages` whose `role` is `"system"`.